**Glossary of response values in Claude's legacy Usage and Cost API**

These entries cover values returned to Claude Console organizations by the usage report (`/v1/organizations/usage_report/messages`) and the cost report (`/v1/organizations/cost_report`).

**`api_key_id: null`.** A usage row that belongs to no API key. Traffic sent from playground in the Claude Console produces it, as did the legacy Anthropic Workbench that came before playground. Grouping by API key doesn't change this, because there is no key to attach.

**Cost value.** A decimal string denominated in cents, the lowest unit of USD. The string `"2500"` therefore means $25.00. A program that displays it as dollars overstates spending a hundredfold.

**`has_more`.** A flag on responses from both endpoints. `true` means that further data is waiting, and `false` marks the final page.

**`next_page`.** The token that accompanies `has_more: true`. The client supplies it on its following request and always uses the most recent one it received.

**`svac_...`.** The ID of a service account. One of these can turn up in the usage report even though nobody in the organization created it, because usage from some Claude Managed Agents sessions is recorded under a service account that Anthropic manages. That account is absent from the list of service accounts that the organization creates.

**`workspace_id: null`.** The default workspace, in usage and cost data alike. It shows up, for instance, when the cost report is grouped with `group_by[]=workspace_id` for chargebacks (billing spend back to internal teams), with or without `group_by[]=description` alongside.